A language-tutoring app uses different Claude models for quick vocabulary lookups and long lesson planning. Before deleting his hand-written function-calling loop, the developer checks that every model in his config works with the replacement.

The replacement is the tool runner, a beta helper in the Claude SDKs that runs tools when Claude calls them and manages conversation state. It supports these models:

- Fable: `claude-fable-5-2`, `claude-fable-5-1`, `claude-fable-5`
- Mythos: `claude-mythos-5-2`, `claude-mythos-5-1`, `claude-mythos-5`, `claude-mythos-preview`
- Opus: `claude-opus-5-6`, `claude-opus-5-5`, `claude-opus-5`, `claude-opus-4-8`, `claude-opus-4-7`, `claude-opus-4-6`, `claude-opus-4-5-20251101`
- Sonnet: `claude-sonnet-5-6`, `claude-sonnet-5-5`, `claude-sonnet-5`, `claude-sonnet-4-6`
- Haiku: `claude-haiku-5-5`, `claude-haiku-4-5-20251001`

His config names `claude-haiku-5-5` for lookups and `claude-opus-5-6` for lesson plans. Both identifiers appear among the twenty supported models, so both parts of the app can switch to the runner.